**`claude-cli-nodejs` folders on hosts for Claude Desktop SSH remote sessions**

The `claude-cli-nodejs` folder on the host of a Claude Desktop SSH remote session contains Claude Code's MCP server logs. Its location in the SSH user's home directory depends on the host's operating system:

| Host | Path |
| - | - |
| Linux | `~/.cache/claude-cli-nodejs/` |
| macOS | `~/Library/Caches/claude-cli-nodejs/` |
| Windows | `%LOCALAPPDATA%\claude-cli-nodejs\Cache\` |